**Experienced with Terraform, new to Claude Platform. Anything I shouldn't take for granted before writing my first config?**

Claude Platform has a Terraform integration, documented alongside its SDKs, and two points vary by resource. First, credentials: each kind of resource needs particular credentials, so check what a kind requires before adding it to your configuration. Second, behavior: every resource acts in its own way under Terraform, so what you observe for one resource may not carry over to the next.

Importing is supported. If you already have Claude Platform resources that were created outside Terraform, the integration can import them. The Terraform documentation also covers installation and authentication.